# Scenario: Turning Scanned Museum Records into One Long Catalogue

A museum has photographs of old index cards plus typed curator notes, about 400K tokens of input in all. It wants Claude Sonnet 4.6 to write a catalogue of around 250K tokens in a single response.

**Does the input suit the model?** Yes. Sonnet 4.6 reads both text and images, and its context window is 1M tokens. Its replies are text only, so the catalogue can describe each object but won't contain generated illustrations.

**Which API can return that much?** The synchronous Messages API stops at 128K output tokens for this model, which is too few. Switching to Claude Fable 5.2, Opus 5.6, Sonnet 5.6 or Haiku 5.5 wouldn't help on that API, because each has the same 128K ceiling and 1M context. The Message Batches API allows Sonnet 4.6 up to 300K output tokens, as a beta, when the request carries this beta header:

```
output-300k-2026-03-24
```

**Which models support the header?** Nine are listed: Claude Sonnet 4.6, Sonnet 5 and Sonnet 5.5; Claude Opus 4.6, 4.7, 4.8, 5 and 5.5; and Claude Haiku 5.5. Claude Sonnet 5.6 is not in that list, which matters if the museum later changes models.

**What does it cost?** Sonnet 4.6 lists at $3 input and $15 output per million tokens, and batch requests are 50% off both:

- Input: 0.4 × $1.50 = $0.60
- Output: 0.25 × $7.50 = $1.875

The run comes to about $2.48. Prompt caching is priced on separate lines: $3.75 per million tokens for a 5-minute write, $6 for a 1-hour write and $0.30 for a read.